A compiled rule added from a plain-English sentence in the Claude Cookbook guide "Content policy enforcement with Claude" is a JSON object with seven keys: `id`, `policy_ref`, `policy_text`, `action`, `uses_llm_fields`, `scope` and `when`. The `policy_ref` is `"custom"`, and `action` is `"flag"` or `"block"`. Conditions name a `field`, an `op` such as `"eq"` and a `value`, and `"not"` can wrap them. The example rule is synthetic, not compliance guidance.

```json
{
  "id": "custom_signup_bonus_over_1000_review",
  "policy_ref": "custom",
  "policy_text": "Sign-up bonus offers greater than $1000 must be flagged for review.",
  "action": "flag",
  "uses_llm_fields": true,
  "scope": {"not": {"field": "state", "op": "eq", "value": "NJ"}},
  "when": {"field": "signup_bonus_over_1000", "op": "eq", "value": true}
}
```